Fable and Mythos models appear among those that support structured outputs, the Claude Platform feature that makes Claude's response follow a JSON schema sent with the request.

- Fable: `claude-fable-5-2`, `claude-fable-5-1`, `claude-fable-5`
- Mythos: `claude-mythos-5-2`, `claude-mythos-5-1`, `claude-mythos-5`, `claude-mythos-preview`

That makes three Fable IDs and four Mythos IDs, seven in total. The feature itself has stable status.